A family doctor is tired of how clumsy the work before and after each appointment feels, and she wonders whether a working physician has ever built software for it without handing the job to a vendor. One account she can look at is a Code with Claude session on claude.com titled around PostVisit AI and how a practicing cardiologist built a working patient follow-up platform in 7 days.

The session describes a cardiologist who built clinical workflow tools for both the pre-visit and post-visit stages. Claude played two roles in that work. It was the coding partner that helped the cardiologist write the software, and it was also the embedded AI, meaning the model running inside the finished tools. For the doctor, the example shows a clinician using Claude to build the product and to power it.